**Q: I assumed `updated_at` on a Claude Academy enrollment was the last time the person opened a lesson. Is that right?**

No, it isn't defined as lesson activity. In a `BetaAcademyEnrollment`, returned by the Claude API's beta List Academy Enrollments endpoint (`GET /v1/organizations/academy/enrollments`), `updated_at` is an RFC 3339 timestamp for whichever of these three events happened latest:

1. Claude Academy recorded the enrollment.
2. The `status` field (how far the member got) or the `badge_issued_at` field (when the course badge was issued) last changed.
3. The member moved the enrollment to this organization.

A recent `updated_at` can therefore come from a move between organizations rather than from progress in the course. The endpoint is for Claude Enterprise organizations only, excluding those with HIPAA readiness enabled.